A workflow run in the Claude Managed Agents beta does not necessarily start the moment it is created: some time can pass after `workflow_run.created`. For agents with dynamic workflows enabled, the signal that the run has actually begun is `workflow_run.status_running`. The same event repeats once the run picks up again after pausing at the budget, so one run can receive it more than once. It is not guaranteed when a run resumes after an interrupt. If a run is idle from the outset, its first status event might be `workflow_run.status_idle`.